The `include_inherited` query parameter of the Claude Tag API belongs on `GET` requests, where it chooses between stored settings and those that apply after inheritance. It returns `400` in two cases: when its value isn't a boolean, and when it's sent with a setup or an update. Responses to Set Up Slack Channel, Update Slack Channel and Update Slack Workspace always hold stored values. The API is in beta, and only Claude Enterprise organizations can use it.